# Group DMs in Claude Tag

A group DM is a Slack direct message among several people. Members can add Claude Tag to one, and it then behaves differently from a one-to-one DM with a member who has connected a Claude account, which runs on that member's own account. In a group DM, Claude acts with its own service accounts, and the organization's usage balance pays for the work.

Two spending controls follow from that arrangement. The organization-wide spend limit caps group DM work together with channel work. The **Default spend limit**, which also covers every channel that has no limit of its own, applies to each group DM.

Several conditions keep Claude from answering in a group DM. The first is the version. If the workspace's **Claude Tag version** is **Legacy (disabled)**, whether chosen on the workspace's own page or inherited from the **Slack** page, Claude doesn't respond. An admin corrects this by opening the workspace's page under **Claude's access > Channels** and choosing **New** for **Claude Tag version** on the **Advanced** tab.

The second condition is membership. When a person from another company is in the conversation through Slack Connect, Claude doesn't answer, and no setting overrides that. On Enterprise Grid, Claude also doesn't answer when the participants have no workspace in common.

An organization can also stop group DM answers on purpose, though no setting targets group DMs alone. Turning off the **Enable Claude Tag** switch that covers the workspace works, and it also silences Claude in the channels that follow that switch. Turning off **Allow direct messages** works too, and it also ends one-to-one DMs with Claude.